Checking a mockup for usability problems and for agreement with a design system is a design critique task. In the Claude Marketplace, the plugin offered for this kind of review is Design, whose listing shows the sample request "Review this mockup for usability issues and consistency with our design system" under the heading Design Critique.